**Q: If I just rename `cli` to `code` in my Claude apps gateway policy, will Claude Desktop's Code tab start obeying it?**

Renaming alone isn't enough. For a Claude apps gateway policy's `code` settings to apply in the Code tab, the policy has to include a `desktop` key, and users' machines need setup first. Plan for one side effect as well: web search turns off in Claude Desktop.

The `desktop` key can be empty. This policy places a deny rule under `code`:

```yaml
managed:
  policies:
    - match: {}
      code:
        permissions: { deny: ["Read(./.env)"] }
      desktop: {}
```

The gateway server must run Claude Code v2.1.296 or later to accept `code`, and all policies in the file must use the same key.